`thinking_mismatch_allowed` is the entry type that the Claude Messages API uses for a `thinking` block that failed the preserved-thinking check on a request that got no error. It appears in the response's `input_transformations` array when the request carries the `thinking-binding-controls-2026-08-01` beta header and omits the `block_binding` field. The header by itself leaves enforcement off and does not alter what the model receives. The API records the check and lists one such entry per failing block, so this is the zero-risk way to locate history edits in production traffic.